**Writing a runbook so a colleague can provision Claude's EFS storage with Terraform. What are the steps, in order?**

For an Enterprise Frontier Safeguards (EFS) Amazon S3 bucket:

1. Save the Claude Console's file, unmodified, alone in a directory. Each bucket gets its own directory.
2. Use Terraform 1.5 or later with AWS provider 5.x or 6.x (`>= 5.0, <= 6.75.0`), and credentials for the AWS account that will own the bucket.
3. Initialize, read the plan, then apply.
4. Press "Test setup" in the Console.

```bash
terraform init
AWS_REGION=us-east-1 terraform apply -var "bucket_name=<bucket name>" \
  -var "organization_id=<organization id>" -var "region=us-east-1"
```

Swap in another region if the Console's command names one. If another company gave you the organization ID, also pass `user_profile_id`, and that company presses "Test setup".